The `relay authenticated` search in a Claude Enterprise MCP tunnel client's log, which confirms that Anthropic accepted the connect token, can come back empty or incomplete. With no log lines in the first seconds, run the search again. If a `relay authenticated` line is still absent, follow the troubleshooting case "The tunnel client never connects". If the lines are present but omit one of your route names, add the route.